The URL of an MCP server is written once on a Claude Managed Agents agent, in `MCPServers`. The entry that adds the server's tools reaches it by name alone. A Go developer using the beta API builds `anthropic.BetaManagedAgentsMCPToolsetParams`, fills `MCPServerName` with the declared name, and takes the struct's address. That pointer then goes into a `Tools` element of type `anthropic.BetaAgentNewParamsToolUnion`, under the variant called `OfMCPToolset`.

```go
Tools: []anthropic.BetaAgentNewParamsToolUnion{
    {OfMCPToolset: &anthropic.BetaManagedAgentsMCPToolsetParams{
        MCPServerName: "github", // the Name declared in MCPServers
    }},
},
```